**Picking a Claude Sonnet model by its retirement horizon**

*Starting a new project on the Claude API and want the Sonnet with the most distant retirement date. Which ones are current?*

Four Claude Sonnet models are Active, which means fully supported and recommended. Their tentative retirement dates are:

- `claude-sonnet-5-6`: not sooner than December 21, 2027
- `claude-sonnet-5-5`: not sooner than September 28, 2027
- `claude-sonnet-5`: not sooner than June 30, 2027
- `claude-sonnet-4-6`: not sooner than February 17, 2027

By that measure, `claude-sonnet-5-6` has the longest horizon. The wording "not sooner than" marks a lower bound, so the model retires on that day at the earliest. The dates hold for Anthropic-operated platforms; partner-operated Amazon Bedrock and Claude Models on Google Cloud (Google managed) keep separate schedules.